An agency administrator is getting messages from staff about a banner that mentions old servers. He searches the Claude for Government admin portal for a switch that would remove it for everyone and can't find one.

There isn't one. In Claude for Government, the admin portal has no setting that hides the Claude Desktop notice "Claude may stop connecting to some older servers". The notice goes away by itself within 24 hours of appearing. Staff who don't want to wait can click **Done** if the **Details** window is open and then click the **X** on the notice at the top of the app, although it can return, for example after an app update. He can tell them that it is an advance warning of a security change and that nothing is broken, then check the agency's HTTPS and SSH servers before January 4, 2027.